**A conversation about empty CloudTrail results**

Priya and Tomás run customer-owned storage on Amazon S3 for Enterprise Frontier Safeguards (EFS), a beta feature of Claude Platform. Their setup created IAM roles that Anthropic assumes to reach the bucket.

**Tomás:** I wanted to see who has been using our roles, so I opened AWS CloudTrail in the bucket's region. Is that the right place?

**Priya:** Switch to `us-east-2` and open **Event history** there. That's the region to check no matter where the bucket itself sits.

**Tomás:** Now I see `AssumeRole` calls. How do I tell whether they're legitimate?

**Priya:** Compare each caller with the Anthropic AWS account named in our setup file. Every `AssumeRole` call into the roles that the setup created should come from that account. We used the file from the Claude Console, and those files name `804820989669`.

**Tomás:** They all match. Does that also give me a list of the objects that were written or deleted?

**Priya:** This check tells you who assumed the roles. If we want reads, writes, and deletes of objects logged as well, we have to set that logging up as an extra step.

**Tomás:** Suppose next month one of these calls comes from an account I don't recognize.

**Priya:** Then we contact our Anthropic account team. The whole approach rests on our own logs: they're how we see who reaches the bucket, and the same goes for a customer-managed key if we register one. Any other caller that turns up in them gets reported to the account team.